**Our reviewer takes a minute or so to approve each browser action Claude proposes. What exactly are they approving against?**

They're approving against the last state report, which is the driver's most recent account of the browser's state. With the beta browser toolset in the Claude Python and TypeScript SDKs, nothing holds the page still after that report. It can change while your reviewer is deciding, and once `confirm` (your approval callable) says yes, the SDK runs the call without checking the page again. An approved action can therefore land on a page that differs from the one the approval was based on.